The Zoom Phone preflight runbook in the partner-built Zoom plugin for Claude has a step named "Confirm Event/Data Correlation" that says which identifiers to store. It directs developers to persist `call_id` for real-time events, and to persist both `call_history_uuid` and `call_element_id` for post-call lookup. The same step says to keep idempotency logic in place for duplicate event deliveries, meaning the code should cope with the same event arriving more than once.